**How do I get a fresh tunnel token when my MCP tunnel was installed by Helm with Workload Identity Federation? And which API token do I revoke afterward?**

On a Claude Platform MCP tunnel (research preview) that uses programmatic access, raise `tunnel.tokenVersion` in `values.yaml`, then upgrade the Anthropic Helm chart with the setup component forced:

```bash
helm upgrade mcp-tunnel \
  oci://us-docker.pkg.dev/anthropic-public-registry/charts/mcp-tunnel \
  --version 2.1.0 \
  -n mcp-tunnel \
  -f values.yaml \
  --set setup.force=true
```

The `--set setup.force=true` flag is needed because an upgrade runs the setup component again only when forced. As for revoking, no API token exists to revoke, since the setup component authenticates through Workload Identity Federation.